**Surely the Spend Limits API returns an error when it can't look up someone's spend? My dashboard only has handling for failed calls.**

It doesn't, so error handling won't catch this case. In Claude Enterprise's Spend Limits API, `period_to_date_spend` is the amount a member has spent so far in the current period. That reading can be temporarily unavailable, and when it is, the field comes back as `"0"` with no error raised.

A `"0"` on your dashboard therefore has two possible meanings: the member really spent nothing, or the figure was missing at that moment. Treat the field as informational. A percent-of-cap column built on it can show an active member at zero. For cost reporting over a date range, grouped by member, use the cost endpoint of the Usage and Cost Analytics API, which also requires `read:analytics`.